"Why does it fail before the agent even starts?" asks a developer of a construction-estimating tool. Her agent should remember each contractor's preferred suppliers between jobs. It worked in testing, but after she pointed it at the company's own machines, every attempt to start a run is refused.

She is using Claude Managed Agents on Claude Platform on AWS, and the remembering is done by a memory store attached to the session. On this platform, a session on a self-hosted environment cannot attach memory stores, and a session that includes one is rejected at creation. Sessions on cloud environments attach them as usual.

She can run the session on a cloud environment and keep the memory store, or stay self-hosted and leave the memory store out. If she needs both together, first-party Claude Managed Agents lets sessions on cloud and self-hosted environments attach memory stores.